A freelance developer looks after Claude setups for three clients, and each one asks where to send its paperwork to Anthropic.

The first, a print shop chain, uses Claude in a vendor's customer support tool, and that vendor asked it to apply for zero data retention or Enterprise Frontier Safeguards (EFS, in beta). It should apply from the vendor's link, which opens the Verification Portal, Anthropic's site for applying to programs.

The second, a surveying firm, wants EFS, but no vendor has asked it to apply. Its route is the standard one, "Apply for Enterprise Frontier Safeguards".

The third, a toy maker, received a link from its coding assistant vendor, and Anthropic has approved it before. It skips the application entirely: it links its organization through the vendor's link and then goes on to finish setup.